**Q: How did Anthropic fill the rooms for its small business workshops?**

Through local partners. Lina Ochman, Anthropic's Head of U.S. SMB, wrote on September 10, 2026 that every room on the Claude SMB Tour was filled by a local partner: chambers of commerce, regional AI hubs and economic development organizations invited their members. The tour consisted of free, half-day workshops that Anthropic ran with its build partner Tenex over six weeks in ten places, among them Chicago, Tulsa, Baton Rouge, Birmingham and Indianapolis. Each stop had roughly 100 business owners, and more than 1,000 owners and operators attended in total.